When a Claude Tag Bundle's secret should go only to part of an outside service, limit it to paths that begin with chosen strings, for example:

```json
"path_prefixes": ["/reports/"]
```

Every string must begin with `/` and stay within 128 bytes, and no more than 8 are allowed. An empty list or null sets no limit, so all paths receive the credential. The field is `path_prefixes`, an optional part of the beta Create Bundle Credential body in the Claude API.